`$next`, the closure that continues the middleware chain in the Anthropic PHP SDK, returns a response for every HTTP status, including 4xx and 5xx. The SDK throws its typed exceptions only after the whole chain has returned. A middleware therefore gets the chance to inspect an error response from the Claude API or replace it with another.

```php
use Psr\Http\Message\RequestInterface;
use Psr\Http\Message\ResponseInterface;

$logErrors = function (RequestInterface $request, \Closure $next): ResponseInterface {
    $response = $next($request);
    if ($response->getStatusCode() >= 400) {
        echo $response->getStatusCode(), PHP_EOL;
    }
    return $response;
};
```